Agents in Claude Managed Agents are versioned, and a PHP developer may want a session to state which version it uses. The short reference, `agent: $agent->id`, supplies only the ID. Supplying the version too calls for the typed form in the Anthropic PHP SDK, which takes `id` and `version` as named arguments: `BetaManagedAgentsAgentParams::with()`. As written here, without a `type:` argument, the call assumes SDK 1.0.0+.

```php
$agentRef = BetaManagedAgentsAgentParams::with(
    id: $agent->id,
    version: $agent->version,
);

$session = $client->beta->sessions->create(
    agent: $agentRef,
    environmentID: $environment->id,
);
```